**We're adding a second and third quality metric to a Claude eval that used to be pass/fail. Can `grade` stay `true`/`false` if I put the new scores in their own fields?**

It can't. The report adapter for `/claude-api build-eval` output takes per-case scores from `grade` and from nowhere else, so extra fields on the row won't be picked up as scores. With more than one metric declared, a bare bool or number makes every metric column render as dashes.

Switch `grade` in `results.jsonl` to a dict keyed by metric id:

```json
{"grade": {"precision": 1.0, "recall": 1.0, "specificity": 0.0}}
```

Have the runner fill in every declared id on every case. The ids are the ones you list under `metrics` in `.claude/hillclimb/<flow>/_state.json`.